**Telling where a Linear project stands**

Whether a Linear project is on track, at risk or off track is expressed as `onTrack`, `atRisk` or `offTrack` in its `health` field. The stage the project has reached is a different value, `status.type`, which can be `backlog`, `planned`, `started`, `paused`, `completed` or `canceled`. Queries that still read the old string `state` on `Project` rely on a deprecated field and should switch to `status`. This guidance for Linear's GraphQL API comes from the linear-api skill in Anthropic's claude-tag-plugins repository.

```graphql
project { status { name type } health }
```